`agent-memory-2026-07-22`, a beta header added on July 2, 2026, altered this Claude Managed Agents endpoint for listing memories:

```
GET /v1/memory_stores/{memory_store_id}/memories
```

With the header, results arrive in a stable, server-defined order, and `order_by` and `order` are ignored. `depth` must be `0`, `1`, or omitted, and other values return a `400` error. `path_prefix` must end with `/` and matches whole path segments instead of a substring. Page cursors issued without the header are invalid with it, so adopting it means restarting from the first page.